Marco is filling in the request form of his company's internal HTTP tool so that a weekly job can fetch employees' Claude Academy progress. He has the URL for `GET /v1/organizations/academy/enrollments` but is unsure which headers belong in the form.

The documented example for the Claude API's List Academy Enrollments endpoint sends two headers. The key travels as a bearer token in the `Authorization` header, and the version header is set to `2026-10-21`:

```bash
curl https://api.anthropic.com/v1/organizations/academy/enrollments \
    -H 'anthropic-version: 2026-10-21' \
    -H "Authorization: Bearer $ANTHROPIC_API_KEY"
```

For this endpoint, `anthropic-version` is optional. The bearer token must be an Admin API key with the `read:academy` scope. Marco's company also has to be a Claude Enterprise organization without HIPAA readiness enabled, and Claude Platform (Claude Console) organizations have no access to the endpoint.